**Our self-hosted Claude Managed Agents server already has an internal address I can reach. Must `-base-url` be `127.0.0.1:8400`, and what goes in `-env`?**

Pass your own address. The `-base-url` flag of `cma-server-admin`, the admin CLI in the release archive, is the address of your server. `http://127.0.0.1:8400` works while a port-forward to the server stays running in another terminal. With any other address at which you reach the server, you need no port-forward. The `-env` flag takes the environment's ID. Here is the port-forwarded form, with the server API key in `ANTHROPIC_API_KEY`:

```bash
echo "$ANTHROPIC_API_KEY" | ./cma-server-admin mint-key \
  -base-url http://127.0.0.1:8400 -env env_01595EKxaaTTGwwY3kyXdtbs -key-file -
```

`list-keys` and `revoke-key` take the same two flags.